**Finding out why a Claude API file upload failed**

A failed request to `POST /v1/files`, the beta Upload File method of the Claude API, can fail in two ways. It may hit one of the general HTTP errors that every method can return, or it may hit a condition listed for this method, for example `organization_on_hold`. A listed condition is identified by a code nested in the response body: inside `error`, then `details`, at the path `error.details.error_code`.